The `sequence-load` skill of the Apollo plugin for Claude Code and Cowork extracts two pieces of sequence information from the user's input. The name of the Apollo.io outreach sequence is the text after "to", "into" or "→". The volume is how many contacts to add, and it defaults to 10 when the user does not specify one. In this sample command, the name follows the arrow and no volume is given:

```
/apollo:sequence-load SDR managers at fintech startups → Cold Outreach v2
```